**Q: "Zero" in zero data retention should cover what we type into Security posture too, shouldn't it?**

It doesn't extend to attestations. Under zero data retention (ZDR) for Claude Code, Anthropic stores both parts of an attestation made on the Security posture page in claude.ai: the fields, such as the control and its value, and the comment, which is the written answer saved with it.

ZDR for Claude Code also leaves the storage period unchanged. The same is true of customer-managed encryption keys (CMEK) and of a HIPAA-ready Enterprise plan: none of the three shortens how long the fields or a saved comment are stored. They stay until someone clears the attestation or Anthropic deletes them along with your organization.